A tech lead, Arjun, wants a Claude Code add-on installed for the project that he is working in. He tacks on the flag that seems natural, running `claude plugin install <plugin> --project`, and the terminal answers `error: unknown option '--project'`.

The `claude plugin install` command in Claude Code has no `--project` flag. The project is chosen with the `--scope` option, which takes `project` as its value, and the plugin is written together with its marketplace, the catalog that Claude Code installs it from:

```shell
claude plugin install <plugin>@<marketplace> --scope project
```

Arjun's line therefore changes in two places: `--project` becomes `--scope project`, and `<plugin>` becomes `<plugin>@<marketplace>`. He runs the corrected command in his shell, where it needs no running Claude Code session.